**Stuck session (Claude Tag)**

A stuck session is how to treat a Claude Tag thread in Slack that stays silent well past the time the task should need. A session is the working run behind a thread in which someone tagged @Claude. Prolonged silence stands out because Claude, when its work hits a wall, usually says so in a reply rather than going quiet. A short quiet stretch is different and usually means that Claude is mid-task.